Kwame, a DevOps engineer on Windows, knows Git is installed because he commits with it every day. Claude Code still can't locate bash, and he would like to tell it exactly which installation to use.

The `CLAUDE_CODE_GIT_BASH_PATH` environment variable does that. First he finds the installation in PowerShell:

```powershell
where.exe git
```

Then he takes the `bin\bash.exe` path from that installation and sets it under `env` in his Claude Code settings.json file. For Git in the default folder, the entry looks like this, with backslashes doubled for JSON:

```json
{
  "env": {
    "CLAUDE_CODE_GIT_BASH_PATH": "C:\\Program Files\\Git\\bin\\bash.exe"
  }
}
```

Kwame substitutes his own install folder. The value must end in an accepted file name, which means `bash.exe`, `sh.exe`, `bash`, or `sh`. Claude Code ignores a path to the `git-bash.exe` launcher.